**Q: As far as I know, the Cookbook is the only learning material for the Claude API outside the reference pages. Am I missing anything?**

You're missing four. The Claude Platform documentation names five learning resources, and the Claude Cookbook is one of them:

1. **Quickstarts:** deployable applications built with the API (https://github.com/anthropics/claude-quickstarts).
2. **Courses:** step-by-step lessons on building with Claude (https://academy.claude.com/courses).
3. **Claude Cookbook:** replicable code samples and implementations (https://platform.claude.com/cookbook).
4. **Use case guides:** in-depth production guides for common use cases (https://platform.claude.com/docs/en/about-claude/use-case-guides/overview).
5. **Glossary:** key terms and concepts for working with Claude and language models (https://platform.claude.com/docs/en/about-claude/glossary).

All five appear under "Learning resources" on the Additional resources page.